`anthropic_beta_external_storage` in the Anthropic Terraform provider is treated differently depending on how the storage comes under Terraform. A create activates the storage, and activation is when Anthropic checks the bucket in the organization's cloud account. An import does not do this: Terraform doesn't activate External Storage that it imports.